**Admin Briefing: Claude Whiteboards on Team and Enterprise Plans**

**What launched.** On November 10, 2026, Anthropic's Claude changelog reported that Claude Whiteboards had become available in beta. The feature is listed under Artifacts, and it lets a team brainstorm with Claude on one shared board.

**Who has access.** The beta is on all paid plans. It works on web, on desktop, and on mobile.

**How the default differs by plan.** Team and Enterprise plans start in opposite states.

| Plan | Default state at the beta announcement | What it takes to enable |
|---|---|---|
| Team | On | Nothing, since it is on by default |
| Enterprise | Off | An admin turns it on in Organization settings > Artifacts |

**What this means in practice.** Being on a paid plan does not by itself put Claude Whiteboards in front of Enterprise users. If people on an Enterprise plan cannot use it, the first thing to check is whether an admin has turned it on, and the place to look is Organization settings > Artifacts. Members of a Team plan do not have to wait for that step.

**Status to communicate.** Messages to staff should describe Claude Whiteboards as a beta feature, which was its status when it was announced.